Claude for Teachers produces two things when it is handed a folder of class data such as scores, attendance and grouping notes. One is a class report. The other is a lesson in which every group of students gets the personalized work it needs. Neither output takes the choice away from the teacher, who decides what actually reaches the classroom.